**Q: I keep seeing `_meta` in MCP messages. Is it just a free-form bag where I can put and read whatever I like?**

Partly. In the Model Context Protocol (MCP) 2026-07-28 schema, the contents of a `_meta` field are described by `MetaObject`, typed as `Record<string, unknown>`. Clients and servers both use it to attach extra metadata to their interactions.

It is not entirely yours, though. MCP reserves certain key names for protocol-level metadata, and implementations MUST NOT make assumptions about the values stored at those keys. On top of that, an individual schema definition may reserve particular names for its own purpose-specific metadata and declares them where it is defined. `RequestMetaObject`, for example, declares `"io.modelcontextprotocol/protocolVersion"`. Keys also have to follow naming rules: an optional prefix plus a name.